**Network requirement for `mask` in `sandbox.credentials.files`**

In Claude Code, a `mask` entry swaps a credential for a placeholder, and the real value is substituted only through the sandbox proxy. It therefore needs `sandbox.network.tlsTerminate`, or `allowPlaintextInject` for plain-HTTP test networks. This example hides the PostgreSQL password file and masks the `gh` hosts file, with substitution on requests to `api.github.com` (Linux and WSL2; macOS makes a masked file unreadable):

```json
{
  "sandbox": {
    "credentials": {
      "files": [
        { "path": "~/.pgpass", "mode": "deny" },
        { "path": "~/.config/gh/hosts.yml", "mode": "mask", "injectHosts": ["api.github.com"] }
      ]
    },
    "network": {
      "tlsTerminate": {},
      "allowedDomains": ["api.github.com"]
    }
  }
}
```